Called away midway through setting up his AI governance assistant, a solo practitioner returns the next morning wondering whether he must begin again.

The cold-start-interview skill (ai-governance-legal plugin, Anthropic's claude-for-legal repository) decides by reading the config file `~/.claude/plugins/config/claude-for-legal/ai-governance-legal/CLAUDE.md`. There are four cases:

- If the file does not exist, the interview starts.
- If it contains `<!-- SETUP PAUSED AT: -->`, the skill greets the user and offers to resume from that section.
- If it has `[PLACEHOLDER]` markers but no pause comment, the template was never completed, and the skill offers to start fresh or resume where the placeholders begin.
- If it is populated, with no placeholders and no pause comment, the skill skips the interview unless `--redo` is given.

With either a pause comment or leftover placeholders in his file, he is offered a way to resume.